**Saw `anthropic.File(...)` in some Go code that uploads to Claude. What are its three arguments for?**

In order, they are a reader with the file's contents, a filename, and a content type. `anthropic.File()` is a helper in the Claude API Go SDK that attaches the filename and content type to the reader, and the multipart encoding of a Files API upload uses both.

Two typical calls, one for plain text and one for a PDF:

```go
anthropic.File(f, "upload_me.txt", "text/plain")
anthropic.File(report, "report.pdf", "application/pdf")
```

Both `f` and `report` are files opened with `os.Open`. The result goes into the `File` field of `anthropic.FileUploadParams`, which you pass to `client.Files.Upload` (SDK 1.65.0 or later, no beta header).